A score of 80% or higher is the mark a student has to reach to pass the closing assessment of Claude Academy's AI fluency course for students. That requirement belongs to the final quiz of "AI Fluency for students". Anything under 80% falls short of a pass, so a learner checking a result on this quiz should compare it with that figure.